**Q: My thinking is that a truncated coding run has usually done the real work already, so the tests should mostly pass anyway. Is that borne out with Claude?**

Anthropic's measurements say otherwise. In its internal repository-task benchmark, it counted the agent attempts that a 16,384-token output cap (the limit on tokens generated in one turn) ended, then checked how many of them still passed. For Claude Opus 5.5, 1 of 66 did. For Claude Fable 5.1 the count was 9 of 117, and for Claude Fable 5.2 it was 20 of 226. That is under one in ten for each model. On this kind of repository work, plan on an attempt that the cap ends being a failed attempt.